**Q: My team already has a Duvo workspace, and a coworker told me the Duvo plugin for Claude is just a read-only way to look at dashboards. Is that all it does?**

No, dashboards are only one part of it. According to the Duvo listing in the Claude marketplace, connecting your Duvo workspace lets you start and monitor agent runs, manage case queues, and pull up both Clarity processes and Pulse dashboards. Starting a run and managing a queue are actions, so the plugin is not read-only. The tool names point the same way: `createCases`, `bulkUpdateCaseStatus` and `createAgent` sit in the list next to `answerPulseDashboardQuestion`.